Renée runs an events business in Los Angeles, and her developer is building an agent that looks up venues and caterers. They want search results suited to that area.

In the Anthropic Terraform provider, the `anthropic_beta_bedrock_agent` resource defines a Managed Agents agent on Amazon Bedrock. Its `web_search` config has a `user_location` attribute, an approximate user location used to localize search results. It has four string fields, all optional: `city` holds a city name, `country` holds a two-letter ISO 3166-1 code in uppercase, `region` holds a region or state name, and `timezone` holds an IANA timezone identifier.

```terraform
web_search = {
  user_location = {
    city     = "Los Angeles"
    country  = "US"
    region   = "California"
    timezone = "America/Los_Angeles"
  }
}
```

The developer places this block under `tools.agent_toolset_20260401.configs` and may supply fewer than four fields.